**Showing a long Claude answer piece by piece from Java**

A chat window that stays blank until the entire reply is ready feels slow. With the Claude API, a Java program can avoid that by asking for the response in chunks and handling each one individually on arrival. In the Anthropic Java SDK, this behavior comes from the streaming methods, for example `client.messages().createStreaming(params)`, where `client` is an `AnthropicClient` and `params` is a `MessageCreateParams`.

```java
try (StreamResponse<RawMessageStreamEvent> streamResponse = client.messages().createStreaming(params)) {
    streamResponse.stream().forEach(chunk -> {
        IO.println(chunk);
    });
    IO.println("No more chunks!");
}
```